The matter-workspace intake in the ai-governance-legal plugin of Anthropic's claude-for-legal repository lists six matter types: use case (internal), vendor AI review, AIA (AI impact assessment), regulatory change, policy project and other. It also asks for one of three confidentiality levels, which are standard, heightened and clean-team. Heightened prompts extra care in cross-matter settings.